**Default contents of the Claude Desktop 3P telemetry export**

The telemetry export from Claude Desktop on third-party (3P) includes session metadata by default: event names, durations, token counts, result counts, and errors. It identifies the signed-in user, and in Claude Desktop 20.12914.0 or later it also carries a project ID. Message content isn't included by default, and nothing about incognito chats is exported. Two kinds of records, skill scans and ratings of replies, can carry text from the user even when content capture (`otlpContentCapture`) is off.